Names like `daily_signups`, `active_users` and `revenue_by_product` tell a reader what each part of a SQL query holds. They illustrate descriptive naming for CTEs, which are written as WITH clauses. When a query has multiple logical steps, splitting it into CTEs makes it more readable, with one CTE for every logical transformation or data source. Anthropic's Data Analyst plugin gives Claude this guidance as the structure rules of its `/write-query` skill.